Knowing that an application runs on AWS does not settle which model ID it should send for Claude Fable 5.2, because two different strings apply:

```text
global.anthropic.claude-fable-5-2
claude-fable-5-2
```

The first line, which begins with `global.anthropic.`, belongs to Amazon Bedrock (bedrock-runtime). The second line, with no prefix, is the one that Claude Platform on AWS takes.